One customer of a résumé-feedback service asks for blunter criticism on a single review. The Ruby developer's workaround is to edit the shared assistant's instructions, run the job, and then edit them back.

Claude Managed Agents offers a narrower option. In the Ruby SDK (the `anthropic` gem), `model`, `system_` and `tools` are set on the agent object, the persistent configuration made with `client.beta.agents.create`. A session can override any of them by using the `agent_with_overrides` form of the `agent` parameter in `client.beta.sessions.create`. The override holds for that session only, so the stored agent stays as it was and other customers' sessions are unaffected.

The edit-and-revert approach also leaves traces, because each update that changes an agent creates a new version. Ordinary reviews keep passing `agent: agent.id` or `agent: {type: "agent", id: agent.id, version: agent.version}`.